Claude Sonnet 5.5 carries the lifecycle status Active (legacy). Anthropic released it on September 28, 2026, and developers can still call it. Its retirement will come not sooner than September 28, 2027. The legacy label reflects that a newer model, Claude Sonnet 5.6, is now the current Sonnet model, and Anthropic suggests that developers using Claude Sonnet 5.5 consider migrating to that successor.